Deleting a project or a file through the Claude Compliance API can fail with 403 Forbidden for a reason other than a missing scope, if the project is in the new projects experience. Before creating a new key, check `error.details.error_code`, because this kind of refusal usually includes an error code. The non-scope 403 is known as "Delete refused by organization settings".